Mail host, recipients and password are all in place for a wine-cellar inventory app's agents, and one step remains. The developer runs self-hosted Claude Managed Agents on Docker Compose and wonders what finishes the job.

Email setup ends with a restart of the server. Timing matters, since a restart fails any check that is running, so she picks her moment. The command is:

```bash
docker compose up -d --force-recreate cma-server
```

Two conditions apply to how she runs it. The terminal must have no `ANTHROPIC_`, `CMA_`, `SSL_CERT_` or proxy variables set, so she checks hers first. The command also needs the same `COMPOSE_FILE` value or `-f` options that started the stack. Afterward, `docker compose ps cma-server` should show `healthy`.